**Self-test: Claude API access problems, with answers**

**1. A request to a Claude Mythos model returns 404 `not_found_error`. A colleague wants to enable data retention right away. What comes first?**
Ask your account team whether you have access to the model. On Claude Mythos models, that 404 can signal either missing data retention or missing access, so access should be confirmed before retention is turned on.

**2. An organization on legacy zero data retention (Legacy ZDR) is told that a model needs retention enabled. Name two ways to stay on zero data retention.**
It can switch to a model without a retention requirement, such as Claude Opus 5.5. It can also use Enterprise Frontier Safeguards, but only if it qualifies.

**3. Which additional path exists when the model is Claude Opus 5.6?**
The organization can check whether it is able to become eligible under Legacy ZDR, as an alternative to enabling 30-day retention.

**4. Claude's certificates are changing to P-384 keys. How do you learn whether your service can handle them?**
Send a request to `https://code.claude.com/docs`, a URL that uses P-384. Make it with the client, proxy, and TLS configuration that your Claude calls use.

**5. That request fails during the handshake with `wrong curve`. What are the options, and which is preferred?**
Enable TLS 1.3, or enable the P-384 curve, `secp384r1`. TLS 1.3 is the recommended option, and it is also the version that the Claude API will require in the future.